An unanswered tool call blocks summarization: if the final `assistant` turn of a Claude conversation ends in a tool call lacking its result, an on-demand compaction request (beta header `compact-2026-09-04`) is rejected with a 400. Supply the tool results and then send the request. Thinking blocks can also stop it on models with preserved thinking. One that doesn't pass the prefix check needs handling in your code before you compact, and its 400 message says the block is `bound to a different conversation`.